**Q: My token is fine, but I left out User-Agent on a Snowflake SQL API call. That header's just a courtesy, right?**

No, it is mandatory. The snowflake-api skill's reference in Anthropic's claude-tag-plugins repository says the Snowflake SQL API v2 rejects any request that arrives without a `User-Agent`. It lists four headers that each request must carry:

```
Authorization: Bearer ${SNOWFLAKE_TOKEN}
Content-Type: application/json
Accept: application/json
User-Agent: <name>/<version>
```

The `Authorization` header holds your Snowflake token as a bearer credential, the two JSON headers set the request and response format, and `User-Agent` follows a name-slash-version pattern. Add it and try the call again.